Before a mortgage brokerage's analysts start using a new housing-data add-on for Claude, the office's IT administrator wants to write down what it contains and which outside address it talks to.

The Claude marketplace listing for the Fragua Data USA plugin answers both questions under the heading "What's included". The plugin, which supplies U.S. real estate market data from Fragua by Atlas Real Estate Analytics, has two parts. The first is a connector, the link to the outside data service. It is named Fragua Data Usa and connects to `apiv2.atlas-reanalytics.com`. The second is a skill named `fragua-data-usa`, which answers questions about U.S. real estate markets and demographics with that connector.

His inventory entry therefore records one connector, Fragua Data Usa, with the host `apiv2.atlas-reanalytics.com`, and one skill, `fragua-data-usa`.